**Cleanup job design: removing the files Claude gave a user**

*Is reading `generated_files` enough, and should a 404 abort the job? Compliance API, Claude Enterprise.*

Read two fields. While the chat still exists, call Get chat messages and collect every `claude_file_` ID in `generated_files` and in `files` on assistant messages. Those IDs aren't returned after the chat is deleted, and the endpoint might not list every file that remains, so your set can be incomplete.

Then pass each ID to Delete file, either before or after deleting the chat. A 404 is what it returns for a file that is already deleted, so it needn't stop the job. The real hazard is shared files: Delete file permanently deletes a file even if another chat or project uses it.